**Worked example: one bakery owner, three ways of using AI**

Maya runs a small bakery and has taken the Claude Academy lesson "Why do we need AI Fluency?". One of that lesson's goals is recognizing three emerging ways of collaborating with AI, named Automation, Augmentation and Agency. Its other goal is understanding what AI Fluency means and why it matters while technology is changing quickly. To practise the first of these, she classifies three things she did during one week.

On Monday she pasted a recipe into an AI system and asked it to double every quantity. She gave a clear instruction and the AI carried out that particular job. In the course's terms this is Automation, where the AI completes specific tasks according to what the person tells it.

On Wednesday she needed ideas for an autumn menu. She proposed themes, the AI suggested alternatives, she rejected some and extended others, and together they wrote the final menu descriptions. This is Augmentation, because she and the AI acted as partners in both the creative thinking and the execution.

On Friday she set up an AI to answer common customer questions for her. She supplied it with her product information and described how it should respond, and then let it handle enquiries. This is Agency, in which a person configures AI to work independently on their behalf.

Maya classifies each case by looking at her own role: on Monday she instructed, on Wednesday she collaborated, and on Friday she configured.